**`compare.py` and `change.md` after a merge**

`compare.py` is the script Anthropic's single-agent-loop-kit uses to compare a merge of two subagents with the last variant that was kept. First the eval is run as the next variant. Then `change.md` is written in the variant directory: its first line says what changed, in one sentence, and the rest says why. The comparison follows:

```bash
python3 <skill folder>/scripts/compare.py .claude/hillclimb/<flow> <last kept variant> <this variant>
```